A response from Claude Opus 5.6 might refer to how quickly the model writes, even though the developer's prompt never raised the subject. Sometimes the model might also repeat text that the developer didn't write. The explanation is a brief note on approximate writing speed, which the Claude API inserts into the system prompt. Its purpose is to give Claude Opus 5.6 a basis for rough estimates of how long something will take.